**Validation rules question: for a web search group, should my tool apply the same allow-list to setting a limit and to removing one?**

Use two lists. When setting through the Set Workspace Rate Limits endpoint of the Rate Limits API, a `web_search` group takes only `tool_uses_per_second`.

Clearing, done by sending a `value` of `null` so the workspace inherits the organization's value again, is looser. Any of the settable limiter types can be cleared on any `model_group`, `web_search`, or `batch` group. For example, `{"type": "tokens_per_day", "value": null}` is allowed on a `web_search` group even though you couldn't set a number for it there. Clearing a type that has no override changes nothing. The endpoint requires Admin API credentials and is not available on Claude Platform on AWS.